**Q: Can having Docker Desktop open break Claude Code's connection to the API? It feels unrelated, but I'm out of ideas, and my curl test passes.**

It can. Docker Desktop and similar container runtimes are able to intercept outbound traffic, which can make Claude Code fail to connect even when `curl -I https://api.anthropic.com` reaches the Claude API from the same shell. A passing `curl` test with a failing Claude Code usually means something sits between the runtime and the network, and a container runtime is one candidate.

To rule it out, quit Docker Desktop or whichever container runtime you use, then retry in Claude Code. If the error remains, check other causes of the same pattern, such as a leftover `ANTHROPIC_BASE_URL` value.